Regular expressions fill half the repository of an electric-car charger market monitor. The developer wrote them to strip junk from fetched pages before passing the text to `claude-opus-5-6`, since each briefing needs many lookups and untrimmed pages are expensive.

Version `web_search_20260209` of the web search tool brought dynamic filtering, which does this job on the platform. Claude writes and runs code that filters the search results before they reach the context window, keeping only relevant content and reducing token use on search-heavy requests. In a Python Messages API call:

```python
tools=[{"type": "web_search_20260209", "name": "web_search"}]
```

Dynamic filtering is available with Claude 4.6 and later models and Claude Mythos Preview. It carries one trade-off: because of it, `web_search_20260209` and later versions are by default not eligible for Legacy ZDR (Zero Data Retention), EFS ZDR or HIPAA readiness. Setting `"allowed_callers": ["direct"]` on the tool turns filtering off.